Artifacts in Claude Code, the feature that turns a session's work into a live, shareable web page, launched in beta on June 18, 2026. At that launch Anthropic made it available to Claude Team and Enterprise organizations. Users could reach it from two places, the Claude Code command-line interface (CLI) and the desktop app, and the resulting pages were viewable in any browser.